Years ago, someone hardened a mobile game's back end by hard-coding the exact certificate it expects from `api.anthropic.com`. The current developer, who uses the Claude API to write quest dialogue, wonders whether that old safeguard will cause trouble.

It should be removed. The TLS certificates for `api.anthropic.com`, `platform.claude.com`, and `claude.ai` are changing to P-384 keys, P-384 being the curve also called `secp384r1`. Most clients need no changes, but two tasks are worth doing now:

1. Remove any certificate pins, both leaf and intermediate. The hard-coded certificate is such a pin.
2. Check that the client, and any proxy it uses, supports P-384.

For the second task, request `https://code.claude.com/docs`, which uses P-384, with the same client, proxy, and TLS settings that the back end uses for Claude.